**Checkpoint archives with `--save FILE` and `--from FILE`**

Two `axt-verify` flags build a checkpoint archive for the Access Transparency transparency log (beta). `--save FILE` writes out, verbatim, the signed checkpoint that the run verified. `--from FILE`, given on a later run, requires the log to prove that it still extends that checkpoint. Store saved checkpoints somewhere you control, daily for example. Even months on, a consistency proof starting at the archived tree size has to lead to the checkpoint the log currently serves, and verification fails otherwise. This archive is the strongest evidence you can hold.